**Q: I'd like my Claude Managed Agents agent to get a second opinion from another model now and then. Which setting covers that, and does it switch on anything else?**

That is the `multiagent` field on the agent. In Claude Managed Agents (beta), it lets an agent optionally consult an advisor model, which is the second opinion you're after. The same field lets the agent hand work to other agents, either as subagents or in dynamic workflows. As for side effects, check the type you choose: with `multiagent_20261001`, dynamic workflows are on unless you disable them. If you want that type without dynamic workflows, turn them off explicitly.